Output-token controls on the Claude API each serve a different goal:

- A prompt that specifies the exact output shape, ideally with an example, shortens the visible answer.
- The effort parameter (`output_config.effort`, on models that expose it) shortens reasoning.
- A stop sequence, such as the sentinel `<CANNOT_REVIEW>`, gives the model an early exit when it cannot proceed.
- `max_tokens` is only a backstop: the model never sees it, and reaching it cuts the response off mid-thought.